**The MCP role approved by seven days without objection**

One role in the Model Context Protocol (MCP) project is granted when its current holders let 7 days pass without objecting. Candidates for it need backing from a pair of Members or Maintainers at different organizations, so two sponsors from one organization do not meet that route. Backing from a single Core Maintainer or Lead Maintainer is enough on its own. The role with these sponsorship and approval rules is Member.